Every launch has its own quirks, which kept some of product manager Jess Yan's processes from ever scaling; she now finds them easy to automate. She can also leave a task running, step away and return to finished work. Her article "Product development in the agentic era" attributes both to Claude Managed Agents, and ties the ability to walk away to the fact that its sessions run in the cloud.